**Questions and answers on writing to the Datadog API**

These answers reflect the datadog-api skill in the datadog plugin of Anthropic's claude-tag-plugins repository.

*Which credentials does submitting a custom metric take?*
The `DD-API-KEY` header is enough. The call is `POST /api/v1/series`, and its body wraps metrics in a `series` array:

```
{"series":[{"metric":"x","points":[[ts,val]],"type":"gauge","tags":[...]}]}
```

*Do logs go to the same host as other Datadog API calls?*
No. Log ingestion through `POST /api/v2/logs` uses the host `http-intake.logs.${DD_SITE}` in place of the `api.` host.

*What goes into a new monitor?*
`POST /api/v1/monitor` takes `type`, `query`, `name`, `message` and `options`. The options include `thresholds`, such as `{"critical":0.8,"warning":0.6}`, along with `notify_no_data` and `renotify_interval`.

*Can a monitor definition be tested before it exists?*
Yes. `POST /api/v1/monitor/validate` accepts the same body as the create call and validates it without making a monitor.

*Must an update resend the whole monitor?*
It does not have to. `PUT /api/v1/monitor/{id}` takes a partial body, so only the fields that change are sent.

*Is there a check to run ahead of a deletion?*
There is when SLOs or composites might reference the monitor. In that case the skill says to call `/api/v1/monitor/can_delete?monitor_ids=1,2` first, and then use `DELETE /api/v1/monitor/{id}`.